**Decision guide: where to spend limited Claude training time**

Two kinds of skill compete for time in a Claude training program, and Anthropic's AI Fluency Index found that they develop very differently.

**Description** is the shaping of what Claude gives you. Its options form a spectrum ordered by durability, meaning how long a feature affects your interactions. Iterating, adding context or uploading a file shapes one response in the moment. Setting up a Project, writing a CLAUDE.md or scheduling a workflow is configuration, and it shapes every response that follows.

**Discernment** is the evaluation of what Claude returns.

| Situation | What to do | Why |
|---|---|---|
| People rarely give examples, set interaction style or state tone expectations | Expose them to different types of Description they can practice | These skills appear to grow organically and non-linearly with time and exposure |
| People accept output without questioning it | Teach Discernment deliberately and repeatedly | It neither grows with tenure nor transfers from feature familiarity |
| There is time for only one area in depth | Concentrate on Discernment | Description develops with use, while Discernment must be taught |
| The order of topics is unclear | Follow the three-step sequence below | It is Anthropic's curriculum model |

The sequence is to teach the product's signature move (its gateway behavior) first, advance along the Description spectrum, and revisit Discernment at every step. Even a quick team session should reinforce the signature move, introduce features that matter to the learners and end with a "now question it" check.

For material to build on, Anthropic's AI Fluency framework and courseware are freely available. The Index tracks these patterns monthly, and the AI Fluency newsletter announces new research.